Step one is finished at a piano-tuning service: the developer has created an assistant that declares the appointment tool server. In the request that starts a run, he has copied in the server's address again, just in case.

That copy is unnecessary in Claude Managed Agents. The agent, created first, already declares the MCP server (the remote provider of tools). The second step creates a session, one run of the agent, with four fields that include neither the server's URL nor its name:

```bash
curl -X POST https://api.anthropic.com/v1/sessions \
  -H "Content-Type: application/json" \
  -H "x-api-key: $ANTHROPIC_API_KEY" \
  -H "anthropic-version: 2026-10-21" \
  -H "anthropic-beta: managed-agents-2026-04-01" \
  -d '{
    "agent": "agent_abc123",
    "environment_id": "env_abc123",
    "async_tools": { "type": "enabled" },
    "vault_ids": ["vlt_abc123"]
  }'
```

`agent` identifies the existing agent and `environment_id` identifies the environment. `async_tools` is set to `{ "type": "enabled" }`. `vault_ids` attaches the vault that contains credentials for the MCP server URL declared on the agent.